**Q: I've got a pair of subagents to merge and another to fold into a skill. They look unrelated to me, so can't I do both and pay for one eval run?**

Not with the single-agent-loop skill in Anthropic's single-agent-loop-kit repository. One of the rules that holds in every step is one change per eval run. The skill's reason is attribution: if two things change at once, nobody can say which one moved the score. A change here means one row of the worklist, such as one subagent folded, one pair merged, or one subagent turned into a tool. Your merge and your fold are two rows, so each is run as its own variant and compared with the last variant that was kept.